"Add" and "Remove" are the two controls for installing and uninstalling a plugin from Claude's unified directory. Selecting a plugin and clicking "Add" saves it to the user's account. If the user later wants the plugin off the account, they open the plugin and select "Remove."